Locating the misplaced text or image is the first step when an async tools request to the Claude Messages API fails over the position of a late result (a follow-up `tool_result` for a call that was already answered). There are two places to look: inside the `user` message that holds the late result, and in a separate `user` message immediately before it. Each place calls for a different edit, yet both produce the same error, `` `tool_result` blocks must come before other content ``.